After a C# request uses Claude's structured outputs with a raw JSON schema, the schema-conforming JSON comes back as text in a content block and still has to be parsed. With the Claude C# SDK this takes two steps on the response from `client.Messages.Create`. First, unwrap each block's `Value` and keep the first one of type `TextBlock`. Second, give that block's `Text` to `JsonSerializer.Deserialize<JsonElement>`.

```csharp
var first = response.Content.Select(block => block.Value).OfType<TextBlock>().FirstOrDefault();
if (first is { } textBlock)
{
    var contact = JsonSerializer.Deserialize<JsonElement>(textBlock.Text);
}
```